**Decision guide: matching a healthcare bottleneck to a Claude use case**

Anthropic's healthcare solutions page highlights four use cases for Claude. The questions below map a team's situation onto them, following Anthropic's own descriptions.

**Is the delay in getting procedures approved in advance?** The matching use case is prior authorization.

**Is the cost coming from denied claims?** The matching use case is insurance claims appeals processing.

**Is the patient inbox overloaded?** The match is care coordination and patient messaging triage. Anthropic's claim is that hundreds of patient messages a day can be sorted in seconds. As the company describes it, messages take one of three paths: Claude identifies urgent issues, routine questions receive a drafted response, and the remainder is routed to the experts.

**Is clinician time going into notes?** The match is ambient scribing for clinical documentation, meaning that a note is produced from a recording of the visit. Anthropic presents this as something health startups can build with Claude's Developer Platform, and it names two further product types for the platform: chart reviews and clinical decision support. Its sample note, which uses illustrative data, draws on the ICD-10 (diagnosis coding) and NPI Registry (provider identifier) connectors. It raises a medication flag and a billing flag for review before anyone signs.

One customer statement on the page concerns documentation directly. Dhruv Parthasarathy, Chief Technology Officer of Commure, said: "With Claude's suite of LLMs, we deliver the quality to automate clinical documentation at scale, saving clinicians millions of hours annually and returning their focus to patient care." The figure of millions of hours is Commure's own claim.